**Resuming a tutoring session after a server restart**

A language-tutoring backend written in Go follows a Claude Managed Agents session and relays the agent's replies to a student. When the server redeploys mid-lesson, the developer's stopgap is to wipe the chat window and redraw whatever arrives next.

The Go SDK supports a two-step reconnect for this. With the event stream already open, the client lists the session's past events and notes their IDs. It then tails the live stream, meaning it follows new events as they arrive, and ignores any event whose ID appeared in the list. The history comes from `client.Beta.Sessions.Events.ListAutoPaging` and the live events from `client.Beta.Sessions.Events.StreamEvents`.

Tool calls paused for a decision still need an answer after the reconnect. That includes an `ask` found in the history with no confirmation and no result.